A university research administrator is advising a professor on whether to apply for federal funding. The professor asks a blunt question: who actually gets this money? The administrator would rather answer from past results than from impressions.

Records of past awards are part of what the Granted plugin for Claude offers. Its Claude marketplace listing says that users can "Analyze 7 million federal award records to see who's actually winning." Among the plugin's five tools is one named `get_past_winners`.

After adding Granted to Claude, the administrator could ask who has been winning federal awards in the professor's field and bring that to the conversation. Two limits are worth keeping in mind: the count of 7 million is the listing's own figure, and it describes federal award records specifically.